**I've been passing the model as a plain string when I create agents in Claude Managed Agents. Now I'd like to set effort too, and I can't see where it would fit. Is there a richer form?**

Yes. The required `model` field of a CreateAgent request in the Managed Agents beta takes either of two shapes. The short one is the bare string that you already use:

```json
{ "name": "researcher", "model": "claude-opus-5-6" }
```

The longer one is an object, `{id, speed?, effort?, inference_geo?}`, where a question mark means optional. Move the model name into `id`, then add `effort` beside it inside the same object. `speed` and `inference_geo` go there as well when you need them. With no extra settings to send, the bare string remains valid.